Marta runs cloud infrastructure for a game studio. An AWS account that used to be attached to the studio's Anthropic organization for verification purposes no longer is, and nobody on her team remembers removing it.

She can trace the removal in the Compliance API activity feed at `GET /v1/compliance/activities`. The activity type `verification_portal_account_unlinked` is recorded when an account that had been linked in the Verification Portal is unlinked from the organization. To find the right entry, she filters with `activity_types[]=verification_portal_account_unlinked` and compares each `account_id` with her AWS account ID. That same string field can also hold a Google Cloud project number or a user profile ID such as "uprof_01HX...", so she should not expect every entry to look like an AWS ID. The matching activity includes an `actor` field and an optional `created_at` timestamp.